**Finding the bad block in a long conversation**

After forty turns with a wedding planning assistant, a request is rejected, and the developer starts reading the whole conversation to find the culprit. The assistant uses async tools on the Claude Messages API, which let slow vendor lookups report back later.

The error text usually does that search already. Most async tool error messages start with the path of the block or field that caused the error:

```text
messages.2.content.0: a `tool_result` can set `status: "running"`, or follow an earlier result of the same call, only when the call's tool is a custom tool that the request defines.
```

Here `messages.2.content.0` means the first content block of the third message, since both numbers count from zero. The developer can open that block directly. Most messages carry such a path, but not all do, so code that parses the prefix should allow for its absence.